**Questions and answers: ambiguous errors when creating a plugin**

These answers cover uploads in the Claude Platform Plugins API.

**Does `409 plugin_name_taken` mean someone else took the name?**
Not necessarily. A request that gets a `409` almost never stored anything, but an earlier attempt of yours may have created the plugin. Check that first.

**My code called Create a plugin only once. How could there be an earlier attempt?**
The SDK and the `ant` CLI repeat failed requests by default. One call may put the upload on the wire up to three times and report only the last response. For the same reason, a final `429` or a `409` with no `error_code` needs a check before a resend.

**Create a plugin returned `registration_pending`. Should I repeat the create?**
No. The plugin exists and its files are stored, so another create gets `409 plugin_name_taken`. What the server left unfinished is registering the skills with claude.ai, which makes them usable by members. Upload the same files as a version of `details.plugin_id`. Neither `x-should-retry: false` on that response nor a first content scan still `processing` is a reason to hold back.

**What differs when Create a version returns it?**
The version was stored as `details.plugin_version_id`. Send the identical request again, after the `retry-after` wait if the header is there.

**Does the extra upload have side effects?**
It adds an identical version that is normally served immediately, and members can then lose the plugin. The error occurs only on plugins that are not pinned, that is, where `served_version_id` has not been set.

**What about a `404` on an upload?**
It almost never means stored. Verify the IDs sent and the other `404` causes. If no explanation fits, treat it like a `5xx` and find out whether the upload was stored.